The founder of a video production company has decided that her staff will stop using a feature they had been trying out on their Claude Team plan, and she wants the data it accumulated cleared away too. She hands the chore to Piet, an Admin, who gets nowhere with either step.

The feature is Claude Duet. On Claude Team plans, two permissions govern it: turning Claude Duet on or off, and deleting the organization's Claude Duet data. Both are held only by Owners and the Primary Owner, so Admins like Piet and members with the User role can do neither.

The founder is the organization's Primary Owner, so she can turn Claude Duet off and delete its data herself. Any Owner at the company could do the same in her place.